# Design Note: Client-Side Checks Before Adding a Project Tag Value

**Context.** Our admin tool calls the Add Project Tag Value endpoint of the Claude Admin API, which puts a value on a project tag key's list. The project tags API is in beta for eligible Claude Enterprise organizations and needs the header `anthropic-beta: ce-project-tags-2026-10-09`. This note separates the checks the form can make from the failures that depend on the key.

**Checked in the form.** The body has one parameter, `value`. The form mirrors the rules behind `invalid_tag_value` (HTTP 400):

- The value is a string of 1 to 256 characters.
- It neither starts nor ends with whitespace.
- It does not begin with `anthropic:`, in any letter case, so `Anthropic:team` is rejected too.
- It has no control, line-break, invisible or blank-looking characters.

A project's tags also take `null`, which removes a key's value. That belongs to project tagging, and this form sends only strings.

**Letter case.** Values are unique within their tag key and matched exactly, case included. The form sends what the user typed and warns that `Sales` and `sales` are separate values.

**Handled from the response.** The tool branches on `error.details.error_code`, since five codes share HTTP 400: `cmek_key_disabled`, `invalid_tag_value`, `tag_key_archived`, `tag_key_not_list` and `too_many_listed_tag_values`. The code `sandbox_egress_restricted` uses HTTP 403, and a fallback branch handles the general HTTP errors.

Two codes get custom messages. For `tag_key_archived`, the tool explains that an archived key takes no new values and that a project's value for it can only be removed or sent back unchanged. For `too_many_listed_tag_values`, it says that the key has reached its maximum number of active values and that values must first be archived in claude.ai's settings.